**Missing saved results on a workflow relaunch**

Claude Code will not automatically restart a dynamic workflow (a script coordinating many subagents) from scratch when a relaunch finds none of the earlier run's saved results. The relaunch fails, and a new run begins only after you request one from Claude. Local sessions and cloud sessions behave identically in this respect. The message that signals this failure is `nothing to resume`.